With a shortlist of designed proteins approved, an assay scientist would like the model's help to plan how to express them and how to test binding. In a few weeks she will also have results to interpret. Her team's declared use case comes from the template in the Binder Gauntlet guide (Anthropic's anthropics/life-sciences repository).

According to the guide, help with planning the expression constructs or the binding assay fits under the statement's results paragraph, but only as far as planning goes. She can ask for that part under the existing statement.

The later work is a different matter. Reviewing assay data and designing the next round of binders is what the guide calls the *design-make-test-loop* library entry. The guide says that work is better declared when the team gets there, so she leaves it out for now.